**Calling Amazon Bedrock as an assumed IAM role from the Claude apps gateway**

An administrator may need the Claude apps gateway to reach Amazon Bedrock under an IAM role, possibly one that belongs to a different AWS account. Since Claude Code 2.1.281, released on September 23, 2026, the gateway can take on such a role through STS and make its Bedrock calls as that role, with a separate session for each developer as an optional choice. The setting that enables this on a Bedrock upstream is `assume_role`.